**Self-hosted sandboxes versus self-hosted Claude Managed Agents**

A self-hosted sandbox relocates one part of Claude Managed Agents (beta): tool execution leaves Anthropic-managed cloud sandboxes for infrastructure you control. Files and network egress stay there as well, and Anthropic continues to run the agent. Each tool call's input and output still travels to Managed Agents on Anthropic's side, because the model has to receive results to choose its next step. The similarly named self-hosted Claude Managed Agents is a separate option, in which the entire service, sandboxes included, runs on your infrastructure.